**From 100ms to 300ms: small animations in Canopy**

The quickest effect lasts 100ms, when a clicked button shrinks to a scale of 0.98. At 150ms come a hovered button growing to 1.02 and a dropdown fading and sliding down. A card's hover lift and a checkbox's drawn-in checkmark each take 200ms. The longest, at 300ms, is a toast notification sliding in from the top. These six timings make up the micro-interactions list for Canopy, the JIRA-like app whose build plan, `prompts/canopy/BUILD_PLAN.md`, is in Anthropic's archived repository `riv2025-long-horizon-coding-agent-demo`.